**`UserPreferenceListResponse`**

`UserPreferenceListResponse` is an object type in Anthropic's Compliance API. It serves as the response type of the endpoint that lists organization members' personal preferences, an endpoint that is in beta:

```
GET /v1/compliance/organizations/{org_uuid}/user_preferences
```

Anthropic's API reference presents the object under the heading "User Preference List Response" and describes it as "The personal preferences a member of the organization has written in their settings."